Claude Science lets a user get figures ready to publish by clicking part of a figure and telling Claude what to change. It also has interactive viewers, in which the user can explore cell types, gene expression and proteins. Claude Science adds scientific research tools to Claude, is in beta, and requires a Pro, Max, Ultra, Team or Enterprise plan.